**Same request, 60 tools all marked strict: fine on `claude-opus-5-6`, 400 on `claude-fable-5-2`. Bug?**

No, you're over a limit. Structured outputs have schema complexity limits that differ by model, and Claude Fable 5.2's are lower than Claude Opus 5.6's. One example is the number of strict tools (tools with `strict: true`): Opus 5.6 allows 256, and Fable 5.2 allows 20. A request that exceeds a limit returns a 400 error.

Bring the request down to 20 strict tools or fewer. The strict tool count is only one of the lower limits, so check your requests against all of Claude Fable 5.2's schema complexity limits before moving Opus 5.6 traffic.